**Q: What exactly does the Messages API compare when I replay a `thinking` block to Claude Sonnet 5.6?**

It compares everything that came ahead of the block. When a request to Claude Sonnet 5.6 includes a `thinking` block from an earlier response, the API runs a prefix check, which confirms that three things are unchanged: the system prompt, the tools, and every message that precedes the block. A reworded instruction, an altered tool definition and a trimmed earlier message all count as changes.

If the check fails, the default result is a 400 error saying that the block is "bound to a different conversation". The fix is to keep conversations append-only, meaning that you add new turns at the end and leave earlier content as it was.